# How to build a change history of Inference hooks settings in Python

Inference hooks sends an organization's prompts, responses and files, or their details, to an endpoint that returns a verdict. The Compliance API feed shows how its settings changed.

**Step 1. Request the right types.** Call `GET /v1/compliance/activities` with `activity_types[]` set to `inference_hooks_config_updated` (configuration created or updated) and `inference_hooks_config_deleted` (configuration removed). Keep paging until `has_more` is `false`.

**Step 2. Extract the state from each update.**

```python
def hooks_state(activity):
    return {
        "enabled": activity["enabled"],
        "mode": activity["enforcement_mode"],
        "prompt_ms": activity["prompt_verdict_timeout_ms"],
        "response_ms": activity["final_verdict_timeout_ms"],
        "oversize_ok": activity.get("allow_files_over_limit"),
    }
```

**Step 3. Label the values correctly.** The boolean `enabled` reports whether enforcement is on after the change. For `enforcement_mode`, `prompt_only` means that prompts alone are inspected, and `prompt_and_response` means that responses are inspected as well. Both timeouts are in milliseconds. `prompt_verdict_timeout_ms` is the time inference waits for the verdict on the prompt, and `final_verdict_timeout_ms` is the wait for the verdict on the response.

**Step 4. Keep three states for oversized files.** When `allow_files_over_limit` is true, a file over the size limit is accepted with no file validation. The field is optional, so `None` has to stay distinct from `False`. It is null or absent on a save that omitted the setting when that setting is unavailable to the organization.

**Step 5. Recognize the turn-on record.** A record is also written when the organization's Inference hooks setting is turned on, and it sets `enabled` to false. On that record, `allow_files_over_limit` is null or absent unless file validation was on.